No error, no progress: when a session on your own Claude Managed Agents server looks like this, check whether anything is polling its environment. A successful start proves nothing, and neither do completed MCP or web tool calls, because those run without a worker. The stall comes at the first call that does require one. The fix on a self-hosted Claude Managed Agents server is to have a worker polling every environment that sessions use.